**I heard the Anthropic and Accenture guide wants you to model costs before the pilot even starts. True?**

Yes. The guide "Deploying AI from pilot to production," introduced by Anthropic on September 14, 2026 and written with Accenture, includes a lightweight total cost of ownership model to build before the pilot. Alongside it, the guide gives a four-part definition of the job the AI will do. The four parts are the user, the task, the output, and a measurable quality threshold. The last part means that the definition names a quality bar that can be measured, in addition to who uses the AI, for what task, and what it produces.